An operations console for a video-captioning service has a Stop button wired to an agent on Claude Managed Agents (beta). A tester presses it after a job has run out of its spending allowance. The request succeeds, yet the session's history shows no trace of the press, and she files a bug.

The button sends `user.interrupt`, and the session was paused at its session budget, the hard spend cap set at creation, with all of its threads halted at the cap. In that state the platform accepts the interrupt but leaves it out of the event list. No thread gets stopped, since each one is paused already.

The press can still have an effect. When the session has open workflow runs, the interrupt can pause them, just as an interrupt at any other moment can. To continue the session, the console should change or remove the budget.